**`redacted_thinking` and `connector_text` in my history: will a different Claude model choke on them?**

*New to this. My conversation has several turns, the last request was refused, and I have a fallback credit token. These blocks came from the first model, so deleting them feels tidy.*

Leave them where they are. On a retry that redeems a fallback credit token (a beta feature), `thinking`, `redacted_thinking` and `connector_text` blocks from earlier turns stay in `messages`. The Claude API handles them for you, so the change of model calls for no cleanup of those blocks on your side.

Deleting them would also work against you. `messages` is one of the fields that must match the refused request for the token to redeem. Copy the earlier turns exactly as you sent them the first time.